Whether a Claude deployment in Microsoft Foundry is Hosted on Azure or Hosted on Anthropic gets decided while you configure the deployment, through a setting whose name does not mention hosting. You open a dropdown menu and select the entry that carries the label of the hosting option you want. The dropdown is **Model version**, found by expanding **Model version settings**.